With the Models API, a program can ask Claude Platform about a model directly. For Claude Fable 5.2, whose Claude API model ID is `claude-fable-5-2`, it supports querying the model's limits and capabilities programmatically. A developer building on Claude Fable 5.2 can use it to look this information up from code instead of copying it by hand from a specifications table.